**Reference: provisioning users after SSO is configured for Claude**

Provisioning is the way users get added to a Claude or Claude Console organization. The method is chosen once single sign-on (SSO) is configured, and the available choices depend on the type of organization.

| Method | Team plan | Enterprise plan | Console organization |
|---|---|---|---|
| Invite only | Yes | Yes | Yes |
| JIT | Yes | Yes | Yes |
| SCIM | No | Yes | Eligible organizations only |

A company on a Team plan that wants something other than Invite only has JIT as its option, since Team plans can't enable SCIM. The limit carries over to Console through the parent organization, the entity that stores SSO settings shared by linked organizations. When a Console organization is merged with a Team plan's parent, it has no access to SCIM provisioning.

**Several organizations under one parent.** Enabling group mappings determines where each user lands. The mappings control which users are provisioned to which organizations under the parent, and the roles they are given there.

**Users who already have an account.** Some people added to the SSO application will have an individual Free, Pro, Team, Max or Ultra account associated with the verified company domain. Enabling SSO leaves their access to that account in place. They switch between it and the Team or Enterprise plan account from the profile icon showing their initials, in the bottom left corner. Anyone who prefers a single account can close the personal one and bring along what can move.